Claude Models on Google Cloud (Google managed) leaves out several tool and agent features. Among server-side tools, code execution, web fetch, and advisor are unsupported. In agent infrastructure, the missing items are Agent Skills, the MCP connector, and programmatic tool calling. Claude Managed Agents is unavailable too. Tool use itself is supported on this Google-operated offering, including the bash, browser use, computer use, memory, text editor, and web search tools.